After a hook error stops the Helm install of a Claude Enterprise MCP tunnel, recovery takes two steps: fix the cause, then run setup again. The cause is in the output of `kubectl -n mcp-tunnel logs job/mcp-tunnel-setup`. For a setup Job whose pod never started, use `kubectl -n mcp-tunnel describe pod <pod>`. Starting over by deleting things is unsafe, because a certificate authority (CA) that the tunnel already has may be stored in the cluster. It can be in the `mcp-tunnel` Secret, so leave that Secret and its namespace in place.